**Q: We skipped parts of setup, so there's no standard clause set and no RFQ template. Am I right that supplier-quote-request won't fill in the quality clauses from typical industry practice?**

That's correct. In the Claude for Manufacturing plugin, the standard clause set comes from the `onboarding` skill. If it's missing, supplier-quote-request lists the clauses found on the current part record and flags the whole set as unverified. Claude is explicitly told not to assemble a plausible list from what plants usually require.

The template gap has its own fallback. An RFQ package is a controlled document that normally uses the plant's own template. Without it, the skill uses a neutral package structure covering every section and flags that the controlled template was unavailable.